Beekeepers mail in hive logs that their association scans as 1075x1520 A4 pages. A standard-resolution-tier Claude model puts a table corner at (462, 653.5), yet nothing is there on the scan, and the volunteer developer suspects a bad answer.

The point refers to the page after the Claude API resized it to 924x1307. Dividing by that size normalizes it to (0.5, 0.5), and multiplying by the scan's dimensions gives (537.5, 760.0), where the corner sits on the original. The Python below uses standard-tier defaults; high-resolution-tier models need `max_edge=2576` and `max_tokens=4784`.

```python
import math

def resized_size(width, height, max_edge=1568, max_tokens=1568):
    def fits(w, h):
        return (
            math.ceil(w / 28) * 28 <= max_edge
            and math.ceil(h / 28) * 28 <= max_edge
            and math.ceil(w / 28) * math.ceil(h / 28) <= max_tokens
        )

    if fits(width, height):
        return (width, height)
    if height > width:
        resized_h, resized_w = resized_size(height, width, max_edge, max_tokens)
        return (resized_w, resized_h)
    aspect_ratio = width / height
    lo, hi = 1, width
    while lo + 1 < hi:
        mid = (lo + hi) // 2
        if fits(mid, max(round(mid / aspect_ratio), 1)):
            lo = mid
        else:
            hi = mid
    return (lo, max(round(lo / aspect_ratio), 1))

def to_relative_coordinates(x, y, original_width, original_height,
                            max_edge=1568, max_tokens=1568):
    resized_w, resized_h = resized_size(
        original_width, original_height, max_edge, max_tokens
    )
    return (x / resized_w, y / resized_h)

rel_x, rel_y = to_relative_coordinates(462, 653.5, 1075, 1520)
print((rel_x * 1075, rel_y * 1520))  # (537.5, 760.0)
```